# Decision guide: slow queue or dead orchestrator in Claude Code self-hosting?

These choices apply to Claude Code self-hosted environments (public beta, Team and Enterprise plans) with on-demand runners, where an orchestrator process starts runners as cloud sessions queue.

**Do you need to know that waits are getting long?** Load `ClaudeOrchestratorQueueWaitHigh` with severity `warning` and `for: 5m`. It works without a namespace edit:

```text
histogram_quantile(0.99, sum by (namespace, le) (
  rate(claude_code_self_hosted_orchestrator_session_queue_wait_seconds_bucket[10m])
)) > 160
```

The alert means that over 1% of the last 10 minutes' queue waits ran past 160 seconds, for 5 minutes in a row. Responders begin with whether `ClaudeOrchestratorDisconnected` is firing, then examine `claude_code_self_hosted_orchestrator_spawn_hooks_total` by result and `claude_code_self_hosted_orchestrator_spawn_hook_duration_seconds`. Its companion, `ClaudeOrchestratorSessionsWaiting`, counts sessions without a runner and leads first to the same hook counter by result, then to runner workloads that don't start.

**Do you need to know that the orchestrator is down?** Neither of those alerts will tell you reliably, and the orchestrator's sample rules won't either. They depend on metrics served by the orchestrator, and all stop firing within about 10 minutes of its failure. Use `ClaudeOrchestratorAbsent`, built on `absent(claude_code_self_hosted_orchestrator_connected{namespace="claude-runners"})` with `for: 5m`.

**How should `ClaudeOrchestratorAbsent` be adapted?**

| Situation | Action |
| :- | :- |
| The orchestrator runs in another namespace | Put that namespace in place of `claude-runners`. |
| Several namespaces run an orchestrator | Copy the alert once for each further namespace. |
| Targets have no `namespace` label | Remove the matcher. |
| A Prometheus server doesn't scrape the orchestrator | Omit the alert from that server's rule files. |

Ignoring either of the last two rows produces an alert that fires after 5 minutes and stays on.